**Killing the shell and its children together in Python**

A stuck command from Claude's bash tool (`bash_20250124`, Claude API) may have launched other processes, and those must stop with the shell. When your `session` object starts bash with `start_new_session=True`, they share a process group that one signal ends. Submit `session.execute_command` to a `concurrent.futures.ThreadPoolExecutor(max_workers=1)`, which returns `future`, then wait:

```python
try:
    return future.result(timeout=timeout)
except concurrent.futures.TimeoutError:
    os.killpg(session.process.pid, signal.SIGKILL)  # shell plus its processes
    session.restart()
    return f"Error: command did not finish within {timeout} seconds"
```

These lines form the core of the helper `execute_with_timeout(session, command, timeout=30)`, whose timeout message goes to Claude with `is_error` set to `true`.